An agency strategist has a client meeting tomorrow. He needs a recap of results, some draft wording, a few ideas for improvement and a sense of who the customers are. Generic advice will not help, because the client wants answers tied to its own Klaviyo account.

The Klaviyo plugin in the Claude marketplace names all four requests. According to its listing, users can ask for performance summaries, content and copy, optimization opportunities, and profile insights. The listing also claims that "AI responds with the full context of your Klaviyo data", which speaks to his worry about generic answers.

The method is conversational. After choosing "Add to Claude" on the Klaviyo listing, he asks in chat for each item: a performance summary for the recap, copy for the drafts, optimization opportunities for the ideas, and profile insights for the audience picture.